**I want CI to fail when an uploaded plugin is flagged. Can I just read the scan verdict out of the create response?**

Not from that response. When content scanning is on, the Claude Enterprise Plugins API answers `POST /v1/organizations/plugins` before the scan has a verdict, so the returned plugin contains:

```json
"content_scan": { "status": "processing", "assessment": null, "reason": null }
```

The result arrives asynchronously. Have your job read the plugin again later with `GET /v1/organizations/plugins/{plugin_id}` (scope `read:plugins`), whose `content_scan` reflects the served version. `assessment` is filled in once `status` is `completed`, as `pass`, `warn`, `fail` or `unknown`. Handle `errored` as well, which means no result can be reported.